Finding individual vulnerabilities is not the aim of stage 1 of the attack-surface-analysis pipeline in the Claude Security plugin for Claude Code; any bugs discovered during the work count only as a byproduct. The same instructions forbid building or running any part of the target and forbid contacting the internet, whatever the reason. These limits belong to the stage named Default Attack Surface Reduction, which looks for default-reachable but unused code to gate instead of hunting for bugs.